**Owkin's connector for Claude and the HistoPLUS agent**

Owkin is a connector listed on the Claude marketplace. Adding it to Claude lets a user interact with AI agents built for biology. Owkin's listing describes the company's work as building such agents for two purposes: to accelerate drug discovery and to de-risk clinical trials.

The agent that the connector currently powers is HistoPLUS. Its raw material is H&E slides, meaning tissue sections stained with hematoxylin and eosin for viewing under a microscope, and those slides come from the TCGA database (The Cancer Genome Atlas). Owkin says that HistoPLUS transforms these slides into "granular, queryable insights."

The choice of H&E slides fits the purpose that Owkin states for the connector as a whole. The listing invites users to "bridge the gap between raw biological data and actionable patient stratification, starting with histopathology." Two terms in that sentence need explaining. Patient stratification is the sorting of patients into groups by shared characteristics. Histopathology is the study of diseased tissue at the microscopic level, the field to which H&E slides belong.

Read together, Owkin's description names a starting point and a goal. The starting point is raw biological data, which for HistoPLUS means TCGA slides. The goal is patient stratification that can be acted on. The words "currently" and "starting with" mark HistoPLUS and histopathology as the connector's present scope.